While reviewing a colleague's pull request for a Windows tutoring app, Tomasz spots a minus sign in front of the frame height and wonders whether it is a typo. It is deliberate. The code follows the GDI example in the Zoom plugin's Windows Video SDK guide, found in Anthropic's knowledge-work-plugins repository, which draws raw Zoom Video SDK frames after they are converted to RGB. The bitmap header there is filled in as follows:

```cpp
BITMAPINFO bmi = {};
bmi.bmiHeader.biSize = sizeof(BITMAPINFOHEADER);
bmi.bmiHeader.biWidth = width;
bmi.bmiHeader.biHeight = -height;  // Negative for top-down
bmi.bmiHeader.biPlanes = 1;
bmi.bmiHeader.biBitCount = 24;
bmi.bmiHeader.biCompression = BI_RGB;
```

A negative `biHeight` marks the bitmap as top-down. The remaining values declare one plane, 24 bits per pixel and `BI_RGB` compression. Tomasz should leave the sign where it is.